The output contract of Anthropic's `k12-lesson-plan-creation` skill requires shared content to be worded once and reused identically across a lesson package. This covers anything found in more than one document: a problem, a source, the exit ticket, vocabulary, look-fors or the numbers of a context. Student pages carry exactly the tasks the plan describes, matching in count, numbers, contexts, reading level and cognitive load. The exit ticket reads word for word the same on the student page, in the plan and on the observation template.